**Q: Why does Claude Code reject my server name? I typed `--env KEY=value` and then `myserver` right after it.**

The order is the problem. In `claude mcp add`, the `--env` option accepts several `KEY=value` pairs, so the CLI treats the word following your pair as one more pair. It reads `myserver` that way and rejects it. Put at least one other option between `--env` and the MCP server's name; for a local stdio server, `--transport stdio` does the job:

```bash
claude mcp add --env KEY=value --transport stdio myserver -- python server.py --port 8080
```

With that option in between, `myserver` is read as the name, and everything after `--` is the command that runs the server.